An administrator at a publishing house, Elena, holds a workspace ID for her editorial team's copy-editing agent. She has been trying to squeeze the ID into the request URL as a path segment, the way a colleague did on Google Cloud.

Her team uses Claude Platform on AWS, where a Managed Agents Update Agent request names the workspace in a header and keeps it out of the path:

```bash
-H "anthropic-workspace-id: $ANTHROPIC_AWS_WORKSPACE_ID"
```

The URL stays short: `https://aws-external-anthropic.$AWS_REGION.api.aws/v1/agents/$AGENT_ID`. Elena stores her ID in the variable `ANTHROPIC_AWS_WORKSPACE_ID`, removes the extra segment from the URL and adds the `anthropic-workspace-id` line. The rest of the call keeps its AWS signing options and the beta header `anthropic-beta: managed-agents-2026-04-01`. Her colleague's form, with the workspace in the path, belongs to Google Cloud (Anthropic managed).